**Q: After moving to Anthropic Python SDK 1.0, two things broke: parsing raw responses in my async code, and creating the Bedrock client, which now throws. Are these bugs?**

Both are intended changes in v1.0, released August 20, 2026.

On the async client, results from `.with_raw_response` now need their `parse()` call awaited. With `response` being such a result, write:

```python
parsed = await response.parse()
```

Add `await` wherever your async code calls `response.parse()` on these results.

The Bedrock error most likely comes from a missing region. Earlier versions of `AnthropicBedrock`, the SDK's client for Amazon Bedrock, defaulted to `us-east-1` when no AWS region was configured. Version 1.0 raises an error in that case. If your code depended on the old default, configure `us-east-1` explicitly, or whichever region you intend to use.